**Avoiding errors reported as output (Claude Agent SDK)**

Checking only for the subtype `"success"` can present error text as though it were the agent's answer, since both arrive in `message.result`. This TypeScript handler for the Claude Agent SDK separates errors, normal output and stopped runs:

```typescript
if (message.type === "result") {
  if (message.subtype === "success" && message.is_error) {
    console.log(`Error: ${message.result}`);
  } else if (message.subtype === "success") {
    console.log(message.result);
  } else {
    console.log(`Stopped: ${message.subtype}`);
  }
}
```

A subtype other than `"success"` lands in the last branch. The first two branches are split by the `ResultMessage` field `is_error`.